Fact-checking accounts for three of the 18 tools in one Claude marketplace news connector. Their identifiers share a prefix and end in guide, publish and review, written in full as `fact-check-guide`, `fact-check-publish` and `fact-check-review`. The connector that supplies them is 中央社新聞 CNA TAIWAN NEWS, which connects Claude to Taiwan's CNA (中央社) and requires an active account.